**commands/ or skills/ for a new Claude Code plugin?**

*My existing plugin keeps everything in `commands/`, like `commands/custom-cmd.md`. I heard that folder doesn't work anymore. Do I have to migrate, and which should I pick for my next plugin?*

The `commands/` directory still works. It holds skills as flat Markdown files, such as `commands/custom-cmd.md`, and Claude Code supports both that location and `skills/`, so your existing plugin can stay as it is. For your next plugin, use `skills/`, the recommended location for new plugins. The difference is structural: `commands/` stores each skill as a single `.md` file, while `skills/` gives each one a subdirectory with a `SKILL.md` file, as in `skills/my-skill/SKILL.md`.